**Can you ask for `latest` when choosing a plugin's served version?**

No. The Claude Enterprise Plugins API answers `400` to `latest` in a served-version change, so a script must send a concrete ID beginning with `pluginver_`. The same status comes back for an unprefixed value, a `null`, a missing field, or an extra field such as `description` added alongside. If the ID is well formed but is not one of this plugin's versions, expect `404` and look the ID up in the plugin's version list. The only body that `POST /v1/organizations/plugins/{plugin_id}` accepts is `{"served_version_id": "pluginver_..."}`.